# How to answer an Inference hooks request

Developers in a Claude Enterprise organization build the AI security server behind Inference hooks: an HTTPS service, operated by the organization or its security vendor, that approves or rejects governed prompts and tool calls (and, in beta, some uploaded files) before Claude acts on them. Security and compliance teams depend on it for inline enforcement of data policies. Handling a prompt involves four steps.

1. **Accept the request.** Anthropic calls the endpoint your organization configured with an HTTPS `POST`. The body carries the conversation transcript.

2. **Confirm the sender.** Signing begins once your organization generates its signing secret. From then on, every request is signed according to the Standard Webhooks specification, which lets your server verify that Anthropic sent it.

3. **Evaluate within the deadline.** Your organization sets a verdict timeout, and the default is 5 seconds. The verdict has to come back inside that window.

4. **Return the verdict.** A verdict is a small JSON object. To let inference go ahead as usual, respond with:

```json
{"action": "allow"}
```

To reject the request, return a `deny` verdict and put the explanation in its `deny_reason` field. The rejected request does not reach the model.

## Writing `deny_reason`

The text in `deny_reason` is for the user. It forms the first part of the blocked-by-policy message, and a standing message set by your administrators follows it, such as who to contact or where to ask for an exception. Where administrators have set nothing, a built-in default tells the user to contact them. The `deny_reason` can therefore concentrate on this particular request. Every denial also lands in the organization's Activity Feed.